**Q: Who ends up with the bill under Linked billing, and is the Console work something I repeat for each customer?**

The customer pays. With Linked billing (beta on the Claude API), the Claude usage inside your product is charged to each customer's own Claude organization.

The Claude Console setup happens once, for your app, and it has to be done before any customer can link. By the end, the app has a client ID, client authentication, an operator service account (the non-human account your back end uses to bill linked customers), and a default workspace. You will also have decided whether the app gets refresh tokens. You don't repeat that app setup for each customer who links.